**How Claude Desktop finds the device-code endpoints**

Suppose `bootstrapUrl` is `https://YOUR_BOOTSTRAP_HOST/user/bootstrap` and the bootstrap server, which supplies per-user configuration, also acts as the authorization server in device-code mode. Claude Desktop drops the `/user/bootstrap` suffix (it treats `/bootstrap` the same way) to get the issuer base, so discovery happens here:

```text
GET https://YOUR_BOOTSTRAP_HOST/.well-known/oauth-authorization-server
```

The JSON at that address lists `issuer`, `token_endpoint` and `device_authorization_endpoint`. An endpoint on any origin other than that of `bootstrapUrl` gets the document rejected. This document is the server's RFC 8414 discovery metadata.